A wholesale buyer wants an agent to handle routine supplier work, yet he wants it to stop and check with him before placing a large order or emailing someone outside the company.

Anthropic's "Zero Trust for AI Agents" guide calls these stopping points escalation triggers. They identify what requires human review before an agent proceeds. The guide's examples of things that might require approval are high-value transactions, access to sensitive data categories and communications with external parties. It advises defining thresholds that balance security against operational efficiency, so the buyer has to decide what order size warrants his review.

Claude Code natively supports escalation triggers in two ways, the guide says. One is the `ask` parameter in `settings.json`, and the other is hooks. If his agent runs in Claude Code, both mechanisms are available for setting up that human review.